A freelance developer comes across a project tied to freee and hesitates before spending a weekend on it. She wants to know two things: whether the company itself released it, and where she can learn why it was designed the way it was.

The project is freee-mcp, and it was released as official OSS, short for open-source software. For the reasoning behind it, she can turn to the Code with Claude session by Ryu Yokoji, Co-Founder and CAIO of freee, in which he walks through the design philosophy behind freee-mcp. The session page lists that walkthrough alongside freee's larger effort, which is rebuilding its product from the ground up to become the software service that AI finds easiest to use.